`/plugin-dev:create-plugin` is a command in the Plugin Developer Toolkit (plugin-dev), a toolkit for building Claude Code plugins. Running it starts an 8-phase guided workflow:

```
/plugin-dev:create-plugin
```

The workflow walks the user through discovery, planning, design, implementation, validation, testing, and documentation of the plugin being built. The toolkit is listed in the claude.com plugin marketplace.